**Can the agent take over the customer's page in Zoom Cobrowse, clicking buttons and filling in forms?**

Not through remote assist, the Zoom Cobrowse SDK feature that lets an agent act on the customer's page. The zoom-cobrowse-sdk skill in the partner-built Zoom plugin says that only scrolling is supported, so `'scroll_page'` is the sole type in its configuration:

```javascript
const settings = {
  remoteAssist: {
    enable: true,
    enableCustomerConsent: true,        // Customer must approve
    remoteAssistTypes: ['scroll_page'], // Only scroll supported
    requireStopConfirmation: false      // Confirmation when stopping
  }
};
```

`enable: true` switches the feature on. With `enableCustomerConsent: true`, the customer must approve. `requireStopConfirmation` controls the confirmation when stopping, and the example leaves it at `false`.